Film crews get their daily call sheets from an agent that reads a long shooting script and queries location, cast and weather tools. Its developer sized the space carefully: script, plus tool results, plus the final sheet. He left nothing for Claude's reasoning, assuming it happens somewhere off to the side.

On Claude Platform, thinking counts against the context window, the space that holds what Claude works with in a request. The plan needs room for it. In a tool loop the amount can grow, because the loop is one assistant turn, and every model, including the agent's `claude-opus-5`, keeps thinking from the turn's earlier requests in the context.

The first request after user input typically has most of the reasoning, and a request that only processes tool results can skip thinking. Trimming blocks mid-turn is unsafe: dropping some blocks of a run returns a 400 error.